`Needed one of:` and `Needed:` appear in 403 scope messages from the Claude Compliance API, and they come from different kinds of endpoint. A read endpoint writes `Needed one of:` and is satisfied by any single scope in the list. A delete endpoint writes `Needed:` and requires the scope it names. Each read endpoint's list also contains `read:org_audit`, a read-only audit scope that covers all Compliance API read endpoints.